**A chain of tool calls that never breaks the cache**

Picture Claude thinking, calling a weather tool, receiving the answer, thinking again and calling a second tool. At each step the application's user turn holds the tool's output and nothing else. On the Claude API, prompt caching stays valid across such turns while thinking is in use. The condition that guarantees this is that only tool results are provided as user messages; once ordinary user text is added, the outcome varies by model.